**Upgrading the model behind a merchant agent: full eval suite, I assume?**

Yes. The commerce-evals skill in the commerce-builder plugin (repository anthropics/commerce-agents) says that choosing or upgrading a model, which means changing commerce-architecture's model fields, runs everything. That is wider than the regression set used on merges or the targeted set used while one flow is being changed. The decision comes from putting the two failure sets side by side, one list of failed cases per model, and comparing them. The skill warns against deciding on the overall score, since a topline moving a point between live runs is noise.